**Which tab does each letter open?**

Pressing `p` in the terminal Inspector brings up Protocol, not Prompts, and `c` is Connect, not Console. Prompts therefore answers to `m` and Console to `o`. Likewise `s` goes to Tasks, its only free letter, which pushes Subscriptions to `u` and Skills to `k`. The remaining letters match their tab's initial: `i` Info, `a` Auth, `r` Resources, `t` Tools, `e` Events, and `n` Network. This collision-avoiding set is the tab accelerator scheme of the MCP Inspector TUI.